A fundraising officer at an animal shelter sent two versions of an appeal to a small group of donors. One version got a few more opens, and his director now wants to adopt it for every future email. He suspects the gap could be chance.

The `mailchimp-ab-testing` skill, part of the Mailchimp Skills – Automations.app plugin in the Claude marketplace, is aimed at this question. Its listing says it designs a Mailchimp A/B or multivariate email experiment and interprets the result "without overreacting to noisy opens or small samples." An A/B experiment compares two versions of an email, while a multivariate one varies several elements.

Both of his worries, a thin sample and a lead measured in opens, are the ones the skill names. With the plugin added to Claude, he can use the skill to read the first result and to design the next test.